**Q: I'm new to Claude Code. Where do the plans from plan mode get saved, and can I keep them inside my project?**

By default, the plan files that Claude Code writes in plan mode go to `~/.claude/plans`, because the `plansDirectory` setting is unset. To store them in your project, give that key a string path, which Claude Code resolves relative to the project root:

```json
{
  "plansDirectory": "./plans"
}
```

Any settings file accepts the key: user (`~/.claude/settings.json`), project (`.claude/settings.json`), local (`.claude/settings.local.json`), or the managed settings that an organization deploys. Keep the path inside the project root and use forward slashes. Claude Code goes back to `~/.claude/plans` when the path leaves the root, or when the resolved path contains a backslash on macOS, Linux or WSL.